`CreateContainerConfigError` and `Init:0/1` are new-pod statuses that point to Secrets when a Helm rollout of a Claude Enterprise MCP tunnel stalls. With `CreateContainerConfigError`, check that the value `tunnel.connectTokenSecret` names a Secret that has a `connect-token` key. With `Init:0/1`, look at the Secret for the server certificate. If that Secret or one of its keys is missing, run setup again or create `tunnel-tls` again.